**The "Enable a product" check in Claude for Government**

**Enable a product** is a check on the Readiness page in the Claude for Government organization admin portal. An unfinished status means that no Claude product, such as Claude Desktop, Claude Code, or Claude for Microsoft 365, is enabled for the organization. With nothing enabled, no client application can start. The organization owner or the tenant administrator clears the check on the Config page.